Yusuf is building an internal dashboard for a school district and needs to know what to store after adding Claude to a Slack channel. A successful (200) response from the beta Claude Tag endpoint Set Up Slack Channel (`POST /v1/organizations/claude_tag/slack_channels`) gives him an object with `type: "slack_channel"` and six more fields:

- `id`, the channel's identifier, starting with `slch_`
- `created_at` and `updated_at`, both date-times
- `settings`, the setting values
- `slack`, holding Slack's `channel_id` and `workspace_id`
- `sources`, the settings level each value comes from

A setting that comes from the channel itself appears in `sources` in this shape:

```json
"model": {
  "slack_channel_id": "slack_channel_id",
  "type": "slack_channel"
}
```

Yusuf keeps the `slack` identifiers alongside `id`. A channel that is not configured, or one removed and set up again, can end up with a new `id`, which is found by looking the channel up by its Slack identifiers.